When Zoom Virtual Agent runs inside a mobile wrapper, the app takes on an extra lifecycle job that is specific to mobile: forwarding bridge events. The optional native bridge in this architecture is for Android/iOS. The partner-built Zoom plugin for Claude, in its virtual-agent skill, names the bridge events to forward as exit, URL commands and `support_handoff`.